A geospatial startup runs an agent's work on its own map-tiling servers through Claude Platform on AWS. The worker process can't sign in with the environment key copied from the Console, and a dashboard meant to show the list of jobs gets nothing back.

The setup is a self-hosted sandbox (beta), and on Claude Platform on AWS it has its own rules. Console environment keys don't work there. The worker authenticates in one of two ways:

- IAM/SigV4
- An AWS-Console API key plus `AnthropicSelfHostedEnvironmentAccess`

The dashboard fails because the `GET /v1/environments/{id}/work` list endpoint is not supported on this platform; the other work endpoints function. One more limit affects the design: sessions on self-hosted environments there cannot attach memory stores.